**`WebFetch` and `WebFetch(domain:*)` in the `allow` list (Claude Code)**

Placed in Claude Code's `allow` list, either rule lets Claude fetch without a permission prompt. They differ in their effect on sandboxed commands. A bare `WebFetch` rule, meaning the tool name alone, doesn't change which hosts those commands can reach. `WebFetch(domain:*)` goes further: sandboxed commands can reach any host that your sandbox settings don't refuse. As a wildcard rule, it needs Claude Code v2.1.172 or later to match fetches.

```json
{
  "permissions": {
    "allow": ["WebFetch(domain:*)"]
  }
}
```